Working from a subfolder of his project, a game developer named Kofi tries to check his Claude Code plugin and is told that something can't be found, although all his files are there.

`claude plugin validate` looks for a manifest inside `.claude-plugin/`, and two messages cover a failed lookup. `File not found: <path>` means the path has no manifest or doesn't exist. The fix is to run the command against the plugin or marketplace root, which is the directory that contains `.claude-plugin/`.

The second message appears when the directory has no `.claude-plugin/` manifest:

```text
No manifest found in directory. Expected .claude-plugin/marketplace.json or .claude-plugin/plugin.json
```

Kofi then has two options. If he aimed at the wrong folder, he points the command at the right one. If the manifest was never written, he creates it.